**PDF summary of the close packet**

The PDF summary is the one-page file in the close packet from the month-end-prep skill of Anthropic's small-business plugin. From top to bottom it shows the business name and month; Key Figures (Revenue, Gross Margin, Net Income, plus Payroll with run count only when a payroll connector is connected); a 150–250 word plain-English P&L narrative; Action Items counts or "Books are clean — no open items."; and the footer "Prepared [Date] · Powered by Claude". It uses the business's own currency code, a clean sans-serif font such as Helvetica and margins of at least 0.75 in on all sides. No logo is required.